**`maintenance` and `verify` compared: two EFS roles that inspect the bucket**

Among the seven IAM roles in customer-owned storage on Amazon S3 for Enterprise Frontier Safeguards (EFS, in beta), `maintenance` and `verify` are easy to confuse. Both read the bucket's configuration and both can list `inventory/`. They differ in which objects they handle.

| | `maintenance` | `verify` |
| --- | --- | --- |
| Objects it reads and writes | Under `slab/`, `media/` and `slab-manifest/` | Test objects under `verify/` |
| Deletion | Adds delete markers and never removes an object version | Deletes test objects and their versions |
| Listing | `slab/`, `media/`, `slab-manifest/` and `inventory/` | Object versions under `verify/`, and `inventory/` |
| What it reads in `inventory/` | The inventory reports | The inventory report manifests |
| KMS key actions | `kms:GenerateDataKey`, `kms:Decrypt` | `kms:GenerateDataKey`, `kms:Decrypt`, `kms:DescribeKey` |

One `maintenance` permission isn't tied to a prefix: the role can list unfinished multipart uploads anywhere in the bucket. On the key side, `verify` is the only one of the seven roles that holds `kms:DescribeKey`.

The deletion row is the sharpest contrast. `verify` can remove versions, but those are versions of test objects. `maintenance` works in the prefixes that include Sealed Safety Data, and there it stops at delete markers.

Both columns apply a second time under `safeguards-data/`. For example, what `maintenance` may do in `slab/` it may also do in `safeguards-data/slab/`. That mirroring holds for `ingest`, `read` and `media-erasure` too, and the lifecycle rules and bucket policy cover those nested prefixes.